Plugins API code that reads a plugin's scan result to find failed updates was flagged for updating on January 7, 2027. The reason is a change to member-owned plugins: a Git-synced update can wait for its content scan, and in the meantime the member keeps the version they have. The change reaches organizations gradually, so such code may meet the new behavior at different times in different organizations.